**`AudioRawData` in the Zoom Video SDK for Linux**

`AudioRawData` is the raw audio interface listed in the Zoom Video SDK Linux API reference that ships with the Zoom plugin in the anthropics/knowledge-work-plugins repository. `GetBuffer()` returns the 16-bit PCM samples, and `GetBufferLen()` reports how many bytes that buffer holds. `GetSampleRate()` gives the rate in Hz. `GetChannelNum()` gives the channel count, where 1 means mono and 2 means stereo. `GetTimeStamp()` returns an `unsigned long long` timestamp.

```cpp
class AudioRawData {
public:
    virtual char* GetBuffer() = 0;           // PCM 16-bit buffer
    virtual unsigned int GetBufferLen() = 0; // Buffer length in bytes
    virtual unsigned int GetSampleRate() = 0;// Sample rate (Hz)
    virtual unsigned int GetChannelNum() = 0;// Channels (1=mono, 2=stereo)
    virtual unsigned long long GetTimeStamp() = 0;
};
```